Tired of being handed one more screen of charts to watch, a security architect wonders whether any team has let analysts simply ask questions in ordinary language. Anthropic's Detection Platform Engineering team, led technically by Jackie Bow, did so with CLUE, which stands for Claude Looks Up Evidence. CLUE is a detection and response platform that the team built over several months. Rather than adding another dashboard to the stack, it provides a natural language interface powered by Claude. That interface connects directly to Anthropic's internal systems via tool use, meaning that Claude calls tools to reach those systems and fetch what it needs. The design targets the problem of evidence scattered across disconnected systems, each with its own query language, which analysts otherwise had to piece together by hand.